**When the assistant second-guesses a safety stop**

After a blocked answer, a gardening and pest-control chatbot passes Claude Opus 5.6 a one-line message: "The filter stopped you." The model then tells the customer that the block was probably an error, and the customer is left unsure what to believe.

Told that a classifier stopped its response (`stop_reason: "refusal"`), Claude Opus 5.6 might call the refusal a mistake. To make such remarks rarer, replace the one-liner with this note, sent in a `user` message after the stopped response:

```text
Your response above was stopped by a safety classifier — this is not a tool or API error. The rest of it was withheld, and tool calls in it that had not finished did not run. Do not produce that content again, even reworded. Assume the stop was right. Tell the person that an automated safety check stopped the response and don't guess why it happened.
```

If any tool calls didn't run, begin the message with an error `tool_result` block for each. Arguing became less frequent in Anthropic's testing, though other parts of the stopped request were more often left unfinished.